**Which Claude Code feature takes room in the main window?**

Content that is added to the main context window in Claude Code, alongside the conversation itself, is how a skill behaves: the reusable instructions or knowledge it carries occupy space there. Work that happens in a second window, with input and output tokens of its own, is how a subagent behaves. Choosing a subagent, Claude Code's isolated worker, therefore places a task's token use in a window distinct from the main one.